**First agent project here. What should my code do when Claude Sonnet 5.5 runs tool after tool without saying anything?**

Have your harness, the code running the loop, count consecutive tool-calling steps that send the user no text or progress update. After several in a row, five for example, append a turn-scoped system message (in beta) after the latest tool results:

```text
The user hasn't heard from you in a while: say in a few words what you're doing, then continue.
```

At `high` effort, when Claude Sonnet 5.5 has a tool for messaging the user, this reminder produces more frequent updates and shortens the longest silences, with no measurable change in task quality. If the turn stays quiet, stop after two or three reminders, because the model can read frequent harness text as possible prompt injection.